# Who holds the clock? Control over retention in the Compliance API

Data reachable through the Claude Compliance API does not expire on one schedule. A useful way to study retention is to ask which party decides when each kind of data disappears.

**Anthropic** sets the horizon for Activity Feed records, the log of activities in an organization: 6 years. An organization whose legal-hold or audit horizon is longer exports feed pages, along with local session transcripts, to its own archive during ingestion.

**The organization** governs chat, file and project content through its claude.ai retention policy, although a user can delete content sooner. Where the policy is shorter than the eDiscovery horizon, chat and file content has to be exported before the window closes, because the API can't return what retention has removed. Claude Tag session transcripts, which come from sessions in the cloud, are also under the organization's control. They have no default period and vanish when a channel is removed, a channel is deleted in Slack, or a Slack workspace is disconnected. Retaining them requires exporting them as they are ingested.

**Shared control** describes local session transcripts, from sessions on users' machines. Anthropic's default is 6 years; a finite custom conversation retention period overrides it, including a shorter one; HIPAA readiness brings it to 30 days. Lengthening a custom period does not revive expired transcripts, so exports come before expiry.

**The API caller** decides for hard-deletes. Content removed through a Compliance API `DELETE` endpoint is gone permanently, with no recovery window, so a workflow that might delete retrieves and archives its target first.